**Someone told me the Conviso MCP Server can't read tickets, requirements or scans, so I'd have to look those up some other way. True?**

No. The Conviso MCP Server, which exposes the Conviso Platform to MCP clients, lists tools for all three, and for applications as well. Tickets have `get_tickets` and `get_ticket`. Requirements have three tools, `get_requirements`, `get_requirement` and `get_project_requirements`. Applications are covered by `get_applications` and `get_application`, and scans by `get_scan_histories`.

```
get_tickets
get_ticket
get_requirements
get_requirement
get_project_requirements
get_applications
get_application
get_scan_histories
```

Beyond reading, the server's curated write shortcuts include creating tickets and running DAST.